A construction site coordinator tracks tasks on a whiteboard that only people in the trailer can see. She can describe the board she wants, with cards moving across columns, but she has no existing project to start from.

In Claude Code, the Lovable plugin's `/lovable:build` command starts from exactly that kind of description. She runs the command and gives a request such as "build me a project tracker with a Kanban board", a Kanban board being the column-and-card layout she has in mind. The command creates a new Lovable project from her words and monitors the build. Deployment to a public URL is optional, so she decides whether the tracker goes online for her crew. The plugin asks her to confirm before it spends build credits and again before it publishes.